The token is valid and exported, yet a machine learning engineer's remote tool server shows up in Claude Code as a failed connection with a `401`. His `.mcp.json`, the project file that defines MCP (Model Context Protocol) servers, contains:

```json
"headers": {
  "Authorization": "Bearer ${ANTHROPIC_AUTH_TOKEN}"
}
```

`ANTHROPIC_AUTH_TOKEN` is one of Claude Code's own credentials, and Claude Code reads such variables as empty in a remote server's `url` and `headers`. The server therefore receives `Bearer ` followed by nothing and rejects the request, usually with a `401`, which Claude Code reports as a failed connection. Exporting the variable again won't help, because the name reads as empty whether set or not, and a `:-default` fallback on it is ignored. If he intends the server to have this token, he copies it into a variable he names himself and references that name.